Three levels is how far, by default and for performance, a Linux sandbox searches writable subdirectories for dangerous files using `ripgrep`. That reaches a file like `a/b/.bashrc`, but dangerous directories or a repository's hooks and config only one level up, for example `a/.git/hooks`, `a/.vscode` or `a/.claude/commands`. Any depth from `1` to `10` can be chosen, trading speed for protection, and depth 0, the working directory, is covered whatever the value. Anthropic Sandbox Runtime (srt) reads the depth from `mandatoryDenySearchDepth`, placed at the top level of the settings:

```json
{ "mandatoryDenySearchDepth": 5 }
```